**Is `high` the top effort level?**

*I've typed my effort option as low, medium or high in TypeScript. Is that the whole range for the Claude API, and where in the request does it go?*

Your type is missing two levels. The parameter `output_config.effort` accepts five values: `low`, `medium`, `high`, `xhigh` and `max`. It sits inside the `output_config` object, not inside `thinking`:

```typescript
const response = await client.messages.create({
  model: "claude-opus-5-6",
  max_tokens: 16000,
  output_config: { effort: "high" }, // low | medium | high | xhigh | max
  messages: [{ role: "user", content: "What is 27 * 453?" }],
});
```

On Claude Opus 5.6, effort controls thinking depth and defaults to `medium`. The two upper levels carry a restriction on Claude Opus 5: using `xhigh` or `max` with `thinking: { type: "disabled" }` returns a 400.